**Self-check: Claude Platform telemetry destinations and spans**

A telemetry destination is what you add, through the Admin API or the Console, to use OpenTelemetry API tracing on Claude Platform. A span is a single operation recorded in a trace. Try each question before reading its answer.

**1. Which requests does the telemetry destinations API offer?**
Create, list, update, delete and test. They apply to destinations and to the destinations' workspaces.

**2. A monitoring job polls the API about a destination. Name two response fields it can read.**
`state` and `delivery_health`. Both appear among the response fields of the telemetry destinations API.

**3. Where is the full set of request fields for creating a destination?**
In the API reference at `https://platform.claude.com/docs/en/api/beta/organization/telemetry_destinations.md`. Note the `beta` segment in that path.

**4. True or false: to try out a destination by API, you have to delete it and create it again.**
False. A test request exists alongside the other four.

**5. Traces are arriving, and an engineer wants to know which span is the parent of another. Is the destinations reference the right place?**
No. Parent and child relationships are defined in the span reference, `https://platform.claude.com/docs/en/api/opentelemetry/spans.md`.

**6. What else does the span reference define?**
The name of each span and the attributes that each span carries. Anyone writing a query that filters on an attribute should copy the exact name from there.